# Postmortem: an invoice extractor after its move to Claude Sonnet 5.6

An example extraction job uses structured outputs, the Messages API feature that gives the model a JSON schema for its answer. Four defects surfaced once it ran on Claude Sonnet 5.6.

**Purchase order numbers that no invoice contained.** The schema required a string for `po_number`, and some invoices have none. When a required value is absent from the input text, Claude Sonnet 5.6 can make one up or fail to match the schema. The prompt already said "use null if missing," which isn't enough. The schema itself must permit it:

```json
{ "anyOf": [{ "type": "string" }, { "type": "null" }] }
```

**An unhandled stop reason.** A rare mismatch ended with `schema_enforcement_failed`, a value the job's previous model never returned. The handler now discards such a response and retries a limited number of times. A deployment on Amazon Bedrock would see an error in its place.

**Truncated records.** `max_tokens` had been sized to the JSON alone. A Claude Sonnet 5.6 response can consume more output tokens than it returns, so the limit is now about twice the expected output, with thinking included in the estimate.

**Fragile parsing.** The reader took the first `text` block and mapped values to columns by position. An earlier block can hold unfinished JSON, and fields might not follow the schema's order. The rewritten reader, on the latest SDK version, accepts JSON only when the stop reason is `end_turn`, parses the last `text` block, and fetches each value by key. The matching rule for strict tool use is to run calls only at `tool_use`.